Requests that reach the Claude API at intervals no longer than the prompt cache's TTL (its time to live) look after the cache themselves. The earliest one writes the entry, and each one after it gets a hit. A dedicated call added on top of such steady traffic only adds another cache write, which is why continuous traffic is a case for skipping the `max_tokens: 0` pre-warm.